Screen share content is not drawn on the video container's surface when an app uses Custom UI mode in the Zoom Meeting SDK for Windows. It gets a separate Direct3D surface in a second SDK-owned child window, and that surface needs `HandleWindowsMoveMsg()` to resync with the Desktop Window Manager (DWM). The function that creates this child window for shared content is `CreateShareRender()`.